Running out of seats stops an invitation instead of enlarging the purchase. Picture a Claude Enterprise plan with a finite seat pool in which members and pending invites have taken every seat. The next attempt to create an invite through the Admin API is refused, no additional seat is bought, and the caller receives a 400 error.